Observe mode is the default for the pull request review crew in anthropics/claude-quickstarts, set in `crew.toml`:

```toml
mode = "observe"
```

In this mode the crew's comment and `report.json` say how many people it would ask to approve. It changes nothing except its one comment and its neutral mark check, and branch rules stay as they are. The crew's CI README advises watching a few weeks of pull requests before turning on enforce mode, and looking hardest at the ones the crew would have let through with no person.